**Q: I'm new to this. Where do I get the Claude add-on for Google Docs, how do I open it, and can our admin roll it out to just one team?**

Install Claude for Google Workspace from the Google Workspace Marketplace. Then open a file and choose Extensions > Claude > Open Claude, and Claude appears in a sidebar next to your file. Your admin has both options: from the Google Admin console, admins can deploy the add-on to the whole domain or only to selected groups. As of October 6, 2026, the add-on was in beta on all paid Claude plans, and the Help Center guide covers setup.